**Q: Is there a single "login" event in Claude Enterprise audit logs that I can filter on? I'd also like to see when people rename themselves.**

Sign-ins are split by method. `user_signed_in_sso` records a sign-in via SSO, and its event info has `domain`, the relevant SSO domain. `user_signed_in_google` and `user_signed_in_apple` cover Google and Apple, each with the `email_address` used. Filter the `event` column on all three to see these together; magic link activity has its own separate events. Leaving an account is logged as `user_signed_out`.

Name changes appear as `user_name_changed`, whose `event_info` holds `old_name` (the previous name) and `new_name` (the replacement).